If outside users rely on a product you built on Claude, pick its route to Covered Models under Legacy zero data retention before reaching the Finish setup step of Enterprise Frontier Safeguards (beta) on Claude Platform. Covered Models are the models that require data retention. The timing matters because the product's organization gets a label in that step which you can't undo on your own: **Customer use**. Products with that label sit outside the data retention exemption, even when their users have no way to prompt the model for open-ended responses.